Ten minutes before a leadership meeting, the CIO of an engineering company asks her Claude Enterprise admin how adoption is going and who is spending the most. There's no time to build a report.

The Analytics page is the fastest way to get that read. The admin opens it from the user menu or at claude.ai/analytics. It shows weekly active users, seat utilization, top connectors, total spend month-to-date, quarter-to-date and year-to-date (MTD/QTD/YTD), spend by model, and a leaderboard of the top 10 users by spend.

If the CIO asks about one product in particular, such as how much the developers lean on Claude Code, the admin switches to a product-specific view. These exist for chat, Claude Code, Cowork and Claude Design, and each breaks down activity for that surface.